**Does blocking mobile apps also hit Claude Duet?**

Yes. The Mobile app restriction setting on Team and Enterprise plans handles Claude Duet's mobile apps the same way it handles Claude for iOS and Claude for Android. That means either block option, Block unmanaged apps or Block all mobile apps, blocks them for the work account. Only No restriction leaves them usable.

Two details are specific to Duet. Its apps may word the block differently from the usual "Not available in this app" message. Also, as a current limitation, dictation, read aloud, and new voice calls may still work in Claude Duet's mobile apps while a restriction is on.